Before setting up Claude in Microsoft Foundry, a developer needs three things in place. One is an Azure subscription that is active. Another is the ability to reach the Foundry portal, located at https://ai.azure.com/. The last is permission on the Foundry resource created during provisioning, granted through an Azure role-based access control (RBAC) role such as Foundry User or Cognitive Services User.